To make Claude Fable 5.2 think more or less deeply, adjust the effort parameter. Trying to switch thinking off with `thinking: {"type": "disabled"}` gets a 400 error from the Messages API, and so does setting a budget through `thinking: {"type": "enabled"}` with `budget_tokens`. Requests are valid when they omit `thinking` entirely or set it to `{"type": "adaptive"}`. Both valid forms use the mode that stays on for every Claude Fable 5.2 request, which is called adaptive thinking.